Tomás, general counsel at a software company, has a written AI policy, a past assessment he is happy with, and firm views on what vendors must promise. He asks what a longer setup would capture that a short one would not.

In the ai-governance-legal plugin from Anthropic's claude-for-legal repository, the cold-start-interview skill offers a 15-minute full setup beside a 2-minute quick one. The full setup adds his use-case registry and red lines, governance tiers, vendor AI playbook positions and escalation matrix.

Two additions come out of his own documents. A house-style template for AI impact assessments (AIAs) is extracted from a seed assessment, meaning a prior one that he shares. The AI policy commitments are extracted from his actual policy. Tomás gets these by answering "full" when the opening preamble asks "Quick or full?"